Some requests in a Claude API Message Batch (a group of asynchronously processed requests) may have to be submitted again after the results are read. Python code can collect the `custom_id` of each such request while iterating the results, then resubmit those requests. Resubmission is the action called for by the result type `"expired"`. The snippet assumes an `anthropic.Anthropic()` client and an existing `message_batch`.

```python
to_resubmit = [
    result.custom_id
    for result in client.messages.batches.results(message_batch.id)
    if result.result.type == "expired"
]
```